# Three Ways to Learn What an Agent Is Doing

An application built on Claude Managed Agents can get information by streaming it, by being notified, or by asking for a list. All three channels were extended on June 30, 2026, and each answers a different question.

## Streaming: what is the agent writing now?

A session's event stream lives at `GET /v1/sessions/{session_id}/events/stream`. The update added event deltas, which are previews of an agent message's text while it is being generated. They were opt-in: a client requested them with the `event_deltas[]` query parameter. The preview came as `event_start` and `event_delta` events, and the finished `agent.message` event followed.

## Notification: what changed while nobody was watching?

Webhooks deliver events to an application so that it does not have to poll. Coverage grew to include three lifecycles: agents, deployments and deployment runs. An application could then react when a new agent version was published, when a deployment was paused, or when a scheduled run failed.

## Listing: what happened earlier?

`GET /v1/sessions` returns sessions in pages linked by cursors, which are values that identify a page. The response gained a `prev_page` cursor next to `next_page`. Moving backward used the `page` parameter:

```
GET /v1/sessions?page=<prev_page value>
```

## Matching need to channel

| Need | Channel |
|---|---|
| Text appearing on screen as the agent writes | Event deltas |
| An alert for a failed scheduled run | Deployment run webhook events |
| A "Previous" button on a session list | `prev_page` cursor |